**Guessing the name of the database-update Job**

A developer for a chain of laundromats wants to see how the pre-startup database step went for their machine-outage agent. They have been scrolling through cluster resources and trying likely names.

No guessing is required. In self-hosted Claude Managed Agents on Kubernetes, the migration (the schema change that runs before servers start) is a Job named after the server's Deployment with `-migrate` appended. A label selector retrieves the Deployment name:

```bash
server=$(kubectl -n cma-server get deployment -l anthropic.com/role=server -o jsonpath='{.items[*].metadata.name}')
echo "$server"
kubectl -n cma-server logs job/$server-migrate
```

Run these in one terminal so that `$server` stays set. Should `echo` print nothing, check whether `kubectl` is pointed at the right cluster before going further.